**The deployment budget is a per-run cap**

The `budget` on a Claude Managed Agents (beta) deployment is copied onto every session that the deployment starts. Each run is therefore bounded separately, and nothing in it limits the deployment's cumulative spend. With an amount of `"500"` cents ($5), each session gets its own $5 ceiling, however many sessions the deployment starts. An edit to the deployment's budget reaches only sessions started after the change; sessions already running are unaffected.